A logistics startup runs a dispatch agent that delegates route lookups to a helper. The developer also wants it to consult another model partway through a tricky rerouting decision, so she starts adding that model to the helper list.

In Claude Managed Agents (beta), that role is an advisor, which the agent consults mid-turn. Within the `multiagent_20261001` block, an advisor is not a roster entry and does not belong in `subagents.predefined_agents`, the list of agents available for delegation. It is configured as the separate `advisor` member beside `subagents`. A Python fragment, where `advisor_model` holds the chosen model and `route_finder` is a stored agent:

```python
multiagent={
    "type": "multiagent_20261001",
    "subagents": {"type": "enabled", "predefined_agents": [route_finder.id]},
    "advisor": {"type": "enabled", "model": advisor_model},
}
```

Amazon Bedrock is the exception: there `multiagent` takes only the older `coordinator` type, and advisor models are not available.